**Q: My inbox and calendar are a mess and I keep missing things. What could Claude Duet actually do about that day to day?**

Claude Duet, Anthropic's proactive agent in research preview, can send you a morning brief and flag the items in your inbox and calendar that need you. It can also draft replies, which come to you for approval. Beyond email and scheduling, it can put together a brief, a deck or a dashboard. Keep in mind Anthropic's own caution for the preview: Claude Duet may misread a thread, and it can miss something that arrives between its check-ins with you.